**How to staff a new Claude for Government tenant**

A tenant holds one or more organizations, and tenant administrators manage it from the tenant portal. These steps follow the rules introduced in releases 2026.11.12.1 and 2026.11.19.1.

1. **Add administrators.** Release 2026.11.19.1 added a way to add a tenant administrator by email address, which is available only until single sign-on is connected. The same release let tenant administrators promote any active member on the **Admins** page, with no need to make that person an Owner first.

2. **Pace the changes.** Limits on how often tenant administrators can be added or removed arrived in 2026.11.19.1. Past a limit nothing changes, and the **Admins** page says when to try again. The tenant's administrators receive an email when one of them adds or removes a tenant administrator.

3. **Check domains before connecting single sign-on.** Since 2026.11.19.1, the first connection needs at least one tenant administrator whose address is at a verified domain. After single sign-on is connected, the last administrator of that kind can't be removed.

4. **Create organizations.** Release 2026.11.12.1 made **Primary Owner email** optional in **Add organization**. Tenant administrators who leave it blank manage the new organization themselves. While an organization has no Owner or Primary Owner, its low-credit emails go to the tenant's administrators, and the Compliance API's `spend_alert.delivered` activity carries `recipient_scope: tenant_admins`.

5. **Create a usage key if you need one.** As of 2026.11.12.1, an Admin API key that reads **Usage and cost reports** can be created by any Owner or Primary Owner of the organization, or by a tenant administrator acting as an Owner there.